**Avoiding a 400 from running tool results in the Claude API**

A Claude API request that includes the `wait_20261101` tool, sends a `tool_result` with `status` set to `running`, or supplies later results for the same tool call will receive a 400 from a model that does not accept these features. Using just one of them is enough to trigger the error. Together they are called async tools. A model's acceptance of them is listed by `GET /v1/models` as the `supported` boolean in `capabilities.async_tools`.